**Besides the legal paperwork, what do our technical teams owe me for the EFS application?**

Three teams contribute to the application for Enterprise Frontier Safeguards (EFS, in beta):

- **Cloud admins:** IDs of your other Claude organizations, AWS accounts, Google Cloud projects and Azure subscriptions that use Claude. For Google Cloud, give project numbers.
- **Product:** whether people outside your company use a product you built on Claude, whether they can prompt the model, and a link to the product with a short description.
- **Security:** a contact who is reachable 24/7. If you apply on Claude Platform, that contact has to be on your company's email domain.

Ask these teams early, since the answers usually aren't in the applicant's hands.